**`max_concurrent_calls` in the self-hosted environment runner (Anthropic Python SDK)**

`max_concurrent_calls` controls tool call concurrency in the beta self-hosted environment runner, which executes a managed agent's tools locally. By default, calls run one at a time. A higher value lets the calls of different session threads run concurrently, and `None` removes the limit altogether. Raising it places a requirement on your code: every tool you supply must then be safe to call concurrently.